**Steps in the prior-auth Decision & Notification stage, in order?**

There are five. In Anthropic's anthropics/healthcare repository, the Decision & Notification subskill of the Prior Authorization Review Skill first loads the assessment from Subskill 1, stored in `waypoints/assessment.json`. Second, it has the reviewer confirm or override the recommendation. The third step generates decision-specific content, such as an authorization number, denial reasons or documentation requests for a pended case, along with the provider's letter. Step four creates the decision waypoint, which is the file `waypoints/decision.json` that records the final decision. The fifth and last step displays a final summary of the request, the outcome, the generated files and the review metrics.